Custom visuals in Claude have no setting to switch on. Claude decides from the request itself whether an inline diagram, chart or interactive visual would help, and builds one when it would. A user can also request one directly with phrases such as "draw this as a diagram," "show me how this changes over time," or "chart this data." The feature is in beta and works on web and desktop, in chat and in Cowork.